# Decision guide: where an @Claude admin makes each change

An admin configuring @Claude, the agent that responds to `@Claude` tags in a connected chat surface, works with the org-level agent, agent scopes for workspaces and channels, and identity profiles. The answers below come from the `config-guide` skill of the claude-tag-troubleshoot plugin in Anthropic's claude-tag-plugins repository.

**Does @Claude need a new GitHub repo?** Begin by installing the Claude GitHub App on that repository. Next, open admin settings and add the repo to the repository permissions of an identity profile.

**Should that repo be cloned automatically into new sessions?** If so, add it afterward to an agent scope's default sources. This last step is optional.

**Does Claude need written guidance?** Use custom instructions, which are free text appended to Claude's system prompt for the sessions under a given agent, agent scope or profile. The available locations are the org-level agent, a workspace agent scope, a channel agent scope, and an identity profile, which carries the text as an instructions addendum.

**Is the guidance a universal convention?** The skill recommends placing it at the org level.

**Does it concern one channel only?** Channel-specific context belongs on that channel's agent scope.

**Should an org-level convention be copied into a channel's instructions as well?** No. The skill warns against duplication, because a channel inherits the org's text automatically and a second copy only bloats the prompt.